**Q: My error output is ugly, so I figured I'd summarize it in my own words for `/debug` in Anthropic's Engineering plugin. That should be as good as pasting it, shouldn't it?**

The skill advises against that. Its first tip is to share error messages exactly: "Don't paraphrase. The exact text matters." Paste the message as it appeared. The second tip from this knowledge-work-plugins skill is to mention what changed, because recent deploys, dependency updates, and config changes are top suspects. A good opening message for the structured debugging session therefore contains the verbatim error text plus a note on any deploy, dependency update, or config change that happened recently.